**Q: Our Claude-based product has a customer who wants to host the safety data itself under Enterprise Frontier Safeguards. What would our team still be able to see?**

Your team would see only the Safety Cases, which are the flags that automated safety monitoring raises about potential risks, and those cases don't include the customer's inputs and outputs. This is the "your customer manages" option of Enterprise Frontier Safeguards zero data retention (EFS ZDR). The customer stores safety data in its own cloud account, and the customer's team reviews the cases. Anthropic notes that the option takes more setup and gives the customer more control. In this arrangement, the customer is the party that has EFS ZDR.